An MDM rollout of Claude Desktop on 3P with Microsoft Foundry uses a `.mobileconfig` file for macOS or a `.reg` file for Windows, and the app produces it through the **Export** button. Before exporting, the administrator chooses **Foundry** as the **Inference provider** under **Connection**, completes the **Foundry credentials** card, and enters one or more Microsoft Foundry deployment names as **Model list** entries under **Models**. All of this is done on an evaluation device, in the window opened from **Developer > Configure Third-Party Inference…**.